**Status report: preserved-thinking repairs, three diffs reviewed**

This sample report comes from a team whose ticket-triage agent calls Claude Haiku 5.5 on the Claude API. With preserved thinking, that model's `thinking` blocks become invalid once earlier history is edited. In the report, the *slice* is the set of replayed conversations, the *first-break pair* is the two requests between which a conversation's history first changed, and the *pair diff* is the `prefix_diff.py` output for that pair, with one attribution line per edit.

**Diff A: stop trimming old tool results.** The pair diff did not change. That outcome has two possible explanations: a wrong diagnosis, or a slice that never exercised the code path. None of our replayed conversations ran long enough to trigger trimming, so we are adding longer ones. We extend the slice and claim nothing more for the fix until it is measured there.

**Diff B: replace the stripped per-turn reminder.** Its attribution line cleared. We have a quality eval and classed this change as behavior-affecting, so we re-ran the eval, and the score moved. A diff that clears its line but moves the eval is recorded and reverted unless it was made for safety. This one was not, so it is logged and backed out.

**Diff C: freeze the rendered system prompt.** Its line cleared, and the diff is kept. A reviewer pointed to one conversation that looked worse afterward. A single conversation's swing justifies neither keeping nor reverting, because the slice is the unit.

**Probe re-run: deferred.** The probe is the end-to-end re-measure, and it waits until all attribution lines on the first-break pair are gone. It will then run on the same slice as its baseline, and we will compare the share of conversations with a break and the first-break turn against the previous kept state.